**Q: How does the computer-use-best-practices demo decide which old screenshots to keep, and what are my options?**

The `image_prune_strategy` setting controls this in the computer-use-best-practices reference implementation (anthropics/claude-quickstarts), and it takes three values:

- `"none"` keeps every screenshot.
- `"simple"` keeps the last N screenshots. The README calls this cache-hostile: once the history exceeds N, a different image is replaced on every turn, so the request prefix changes and the prompt cache misses.
- `"interval"`, the default, keeps the prefix stable for `image_prune_interval` turns, so the cache keeps hitting during that stretch.

Prefix stability matters because prompt caching helps only when the start of the request is byte-identical between calls. To disable pruning in a TOML config file:

```toml
image_prune_strategy = "none"
```